Readers of a cycling-news digest complain that background paragraphs written by Claude Opus 5 miss races from September 2026. The developer wonders how recent each Claude model's knowledge really is.

The figure to check is the reliable knowledge cutoff, the date through which a model's knowledge is most extensive and reliable:

- **May 2026:** Claude Opus 5, whose training data cutoff is also May 2026
- **Jun 2026:** Claude Fable 5.2 and Claude Haiku 5.5
- **Oct 2026:** Claude Opus 5.6 and Claude Sonnet 5.6

September 2026 lies four months past Claude Opus 5's cutoff, and past those of Claude Fable 5.2 and Claude Haiku 5.5 too. Only Claude Opus 5.6 and Claude Sonnet 5.6 have cutoffs that reach beyond it. The developer can switch to one of those two, or stay on Claude Opus 5 and include the race reports as text in the prompt.